Rapid prototyping and exploring security-related ideas are two activities for which Claude is called "ideal" in Powered by Claude, the curated list on claude.com of businesses that use Claude. The judgment belongs to the company whose listing contains it: Trail of Bits, which also says it develops custom tools targeting specific vulnerabilities.